attribution-conversion-lag is the skill in Attribution PPC & Organic - Automations.app, a plugin in the Claude marketplace, for work where conversion lag and cohort maturity is the primary task. It chooses a consistent date basis, either acquisition date or conversion date. It then estimates maturation, with the restriction that the estimate comes only from available comparable historical cohorts.